When a dental-supply distributor closes its account, the quoting tool it used must cut every Claude billing link for that company. The tool's developer isn't sure that all the link identifiers were recorded.

The Claude Platform OAuth (beta) revocation endpoint, `https://auth.claude.com/v1/oauth/revoke`, takes the client authentication parameters plus exactly one target. `connection_id` (an `ocon_` ID) ends one of the app's connections. `token` ends the connection that an access or refresh token belongs to, with all its tokens; an access token approved under the deprecated `org:billing_attribution` scope ends only itself. `user_profile_id` (a `uprof_` ID for the profile representing the customer) ends all of the app's connections on that profile, which fits here:

```json
{
  "user_profile_id": "<uprof_ ID>",
  "client_id": "<client ID>",
  "client_assertion_type": "urn:ietf:params:oauth:client-assertion-type:jwt-bearer",
  "client_assertion": "<JWT from your identity provider>"
}
```

A `token_type_hint` parameter is accepted and ignored.